At a public library, a morning session and an evening session of an acquisitions agent both need the same running list of requested titles. The evening session also tries to create a scratch folder at `/mnt/memory/tmp/` and gets an error.

Both behaviors follow from how Claude Managed Agents mounts memory stores (beta), its persistent collections of text documents. The agent reads and writes a mounted store with the standard agent toolset. Writes under the store's own mount path are persisted to the store and stay in sync across sessions sharing it. Anywhere else under `/mnt/memory/`, writes fail, because the sandbox mounts that parent directory read-only.

Self-hosted sandboxes work differently: each store's directory is a local copy that the environment worker syncs, not a live mount, so a change reaches the store and other sessions only at a sync. On Amazon Bedrock, service-run memory tools replace the mounted directory.